**Typing "go ahead" in chat doesn't resolve a pending call**

A user sees a waiting tool call and types "go ahead". In Claude Managed Agents with async tools, that text is only a `user.message`, and apart from after some stops the call stays open until it is properly answered. The user may also see no reply for a while, since the agent might hold it until a script produces output or the calls end. Text written alongside starting or awaiting a script might produce no event at all. Request a report explicitly to improve the odds of an `agent.message`.